# How to build the start screen of a multi-server MCP application

This guide is for developers of an AI application that uses the Model Context Protocol (MCP), version 2026-07-28. The running example is a personalized travel planner.

1. **Connect the servers.** One application can bring several servers together through a unified interface, each contributing its specialty. The planner uses a Travel Server for flights, hotels and itineraries, a Weather Server for forecasts and climate data, and a Calendar/Email Server for schedules and communications.

2. **Give prompts an entry point.** Prompts are the instruction templates that servers offer, and `prompts/list` discovers them. Common choices are a slash menu, where "/" reveals entries such as /plan-vacation, a command palette with search, buttons reserved for prompts in frequent use, and context menus that propose relevant ones.

3. **Check the interface against four principles.** Can users discover the available prompts easily? Does a clear description explain each one? Is argument entry natural and validated? Can users see the underlying template?

4. **Let the user choose resources.** Resources are read-only data sources identified by URI, and one selection can span servers:
   - `calendar://events/2027-06` from the Calendar/Email Server
   - `travel://preferences/europe` from the Travel Server
   - `travel://past-trips/spain-2023` from the Travel Server

5. **Read the resources first.** The application reads all of the selected resources to assemble context for the model. In the planner, that yields available dates, preferred airlines and hotel types, and places the user enjoyed before. The model then follows the prompt with this context.